An unused key is sitting in the AWS account of a company that makes a board-game rules explainer, left over from a cancelled project. The developer would prefer to repurpose it for the app's Claude data over requesting a fresh one.

That works. Customer-managed encryption keys (CMEK) accept a key that already exists in AWS KMS, and the way to adopt it is to replace its key policy with the CMEK policy. That policy has three statements: `AccountRootAdmin` for the AWS account, plus `AllowAnthropicCMEKCrypto` and `AllowAnthropicCMEKDescribe` for Anthropic's IAM role.

The key's history decides whether three are enough. The leftover key has never touched Claude data, so the standard policy fits. Replacing the policy on a key that already protects Claude data is a different case: there the new policy needs one more statement on top of those three.